"Why can't the script download the tide tables?" asks a developer building a surf-forecast app. She has Claude running Python through the Claude API's code execution tool (`code_execution_20260120`). Fetching a URL from that code fails, and so does installing an oceanography package.

Both failures have one cause. The code execution tool runs in an isolated, fully sandboxed container with no internet access. Code inside cannot reach outside sites, and no packages can be installed at runtime.

Her design should rest on what the container already has: Python 3.11 with pre-installed libraries such as numpy, scipy, pandas and matplotlib. The tide tables can be uploaded as a supported data file, for example CSV or JSON. Any logic from the missing package has to be written with the pre-installed libraries.